To hold on to the auto-compact sizes you saved for native 1M models in Claude Code, and to have 1M saved for the models in your `/model` picker that were still on `auto`, there is one option to pick in the "Autocompact now defaults to 400k tokens" prompt: **Keep**. Remember its limit, which is that a model version released afterward starts without a saved size when you move to it.